**I'm charting which Claude Code versions our team runs using `service.version`, and some of the values don't look like Claude Code versions at all. Is the export broken?**

One kind of session reports a different version on purpose. In Claude Code's OpenTelemetry export, the `service.version` resource attribute normally holds the Claude Code version. The exception is local sessions from the Code tab in the Claude Desktop app, which report the Desktop app version by default. Code tab sessions also report `service.name` as `claude-code-desktop` by default, while terminal sessions report `claude-code`, so grouping your chart by `service.name` helps you keep terminal versions apart from Code tab values.